Where should instrumentation go when a team wants spans for the file and bash operations that an agent runs in its own container? With Claude Managed Agents (beta) and an environment of `config.type: "self_hosted"`, the API produces no tool spans for tools executed in that sandbox. The OpenTelemetry spans come from the process that runs the SDK's `EnvironmentWorker`, in Python, TypeScript or Go. That process needs a registered tracer provider, and the sandbox must be able to reach the tracing backend.